**Narrowing `allowed_inference_geos`**

`allowed_inference_geos` lists the inference geographies a workspace permits, and narrowing it reaches existing Claude Managed Agents resources. If an agent's `inference_geo` pin (its fixed geography for model requests) falls off the list, new sessions can't be created from that agent, and sessions already running refuse further turns. Pins are never grandfathered, since workspaces rely on them for compliance.